**Q: A plugin recommendation appeared in Claude Code, I stepped away, and it was gone. Did it install by default?**

Nothing was installed. In the **Plugin recommendation** dialog, which Claude Code shows when a CLI hints at its official-marketplace plugin, giving no answer for 30 seconds counts as **No**. The dialog offers three choices:

```text
1. Yes, install
2. No
3. No, and don't show plugin installation hints again
```

**Yes, install** installs the plugin at user scope. **No, and don't show plugin installation hints again** turns off future hint prompts for you as a user, not only for that plugin. Claude Code prompts just once ever per plugin regardless of the answer, so this recommendation won't be shown again.